**Tool use clearing, thinking clearing. ZDR? HIPAA?**

ZDR yes, HIPAA no. Both kinds of clearing are context edits, part of the Claude API's context editing feature, which you use through `context_management` on `/v1/messages`. The edits are applied in real time, and the feature is eligible for zero data retention under Legacy ZDR and under Enterprise Frontier Safeguards (EFS ZDR, currently in beta).

Context editing sits outside HIPAA readiness. A feature that isn't HIPAA eligible stays outside the arrangement even if the request goes through, so don't send protected health information (PHI) in requests that use `context_management`. A standard Messages API call without it is eligible for both ZDR and HIPAA readiness.